**`ccr_agent_proxy_rule_` events**

A proxy rule in Claude Tag's Activity Feed events is a domain entry or the hosts and paths that get a Bundle credential. `ccr_agent_proxy_rule_created` is recorded when a domain entry or credential is added. `ccr_agent_proxy_rule_updated` is recorded when a domain entry changes, or a credential's hosts or paths change. `ccr_agent_proxy_rule_deleted` is recorded when a domain entry or credential is deleted. Adding or deleting a credential, or changing its hosts, records both a credential event and a rule event. The Claude Tag API is in beta, for Claude Enterprise organizations only.